The timing misleads a car-rental support team. Their bot falls back from Claude Fable 5.1 to an older model that cannot read its `thinking` blocks, and from then on builds its tool list according to which model answered last. The fallback turn reports only the model drop, `model_binding_mismatch`. Trouble appears one turn later.

When Claude Fable 5.1 resumes, it receives thinking blocks minted under the old text together with the re-rendered version, and the Claude API's prefix check treats that as an edit. Its first turn back reports one of these patterns:

- `system_rerendered`, when the system prompt changed, as with a fallback banner left in `system`
- `tool_set_changed`, when a tool was added or removed
- `tool_schema_changed`, when a tool's description or schema changed

Keep `system` and `tools` as they were, and deliver anything that must change as an appended `role: "system"` message.